A colleague asks Fatima, a solo general counsel, for just the list of counterparty consents on a closed acquisition, in a form that can be pasted into a document. Later she will want everything as a spreadsheet file.

Both requests go through Mode 5, Export, of the integration-management skill in Anthropic's corporate-legal plugin:

```
/corporate-legal:integration-management --export [--format csv|table] [--section all|consents|contracts|workplan]
```

The command turns the post-closing integration tracker into a flat CSV or a markdown table. For the colleague, she picks the table format and the consents part:

```
/corporate-legal:integration-management --export --format table --section consents
```

For the full file she needs no options, because the default is all sections in CSV. The other choices for `--section` are `contracts` and `workplan`.